The HighQ plugin for Claude, which connects Claude to matters a team manages in HighQ, gives read-only access. Claude can retrieve data from HighQ files, folders and iSheets through it but cannot write to them. According to the plugin's Claude marketplace listing, access also "always follows your existing HighQ permissions".